Rate limits, dollar caps and the list of allowed models can differ from one seat tier to another when an agency deploys Claude. Administrators set these values for a specific tier by means of group mappings in SCIM, the identity provisioning standard. Anthropic described the mechanism on July 7, 2026 as a feature of Claude for Government.